A junior associate has been handed a client's homemade letter disputing a copyright removal and must work out what it leaves out. The takedown skill in the ip-legal plugin of Anthropic's claude-for-legal repository lists four elements of a DMCA counter-notice under §512(g)(3), and says every one must be present.

The first is the subscriber's signature, physical or electronic. The second identifies the removed material and its location before removal, meaning the URL where it was. The third is a statement under penalty of perjury that the subscriber has a good faith belief the material was removed or disabled as a result of mistake or misidentification. The fourth gives the subscriber's name, address and telephone number, together with consent to federal district court jurisdiction and acceptance of service of process. The skill's `--counter` mode drafts the notice around these four items.